**I maintain a Claude Code plugin marketplace, and CI runs `claude plugin validate` once at the repo root. A broken agent file still slipped through. How did it miss that?**

A marketplace run doesn't look inside the listed plugins' files. From a marketplace directory, Claude Code doesn't open the skill, agent, or command files of plugins that the marketplace lists in other directories, and it doesn't open the MCP server files they bundle.

To find errors in those files, validate each plugin directory separately, in addition to the root:

```bash
claude plugin validate .
claude plugin validate plugins/formatter
```

Add one such line to the CI job for every plugin directory that the marketplace lists, so each plugin gets its own validation run and exit code.